Zoom's classic OAuth scopes `meeting:read` and `meeting:read:admin` cover APIs that read meeting information. Among them are Get a meeting, List meetings, List upcoming meetings, List meeting templates, Get meeting invitation, Get meeting's token, Get livestream details and Get a meeting survey. Both scopes also list the reads for registrants (List meeting registrants, Get a meeting registrant), for registration questions (List registration questions) and for polls (List meeting polls, Get a meeting poll). This mapping is recorded in the classic scopes reference of the Zoom plugin for Claude.